**Claude Code v2.1.323 and the band above the prompt**

Version 2.1.323 of Claude Code is the dividing line for how mods share the band above the prompt (the `AbovePrompt` render site). Before it, all mods shared one drawing, and the element tree a mod returned replaced what later-running mods drew. A mod that supports those older releases too puts the result of `await next(e)` among the children of a `Box` that stays valid. On v2.1.323 or later, each mod has its own row, and that child doesn't draw other mods' rows.